**We've been putting free-form text in one Claude project tag and now hit `too_many_unlisted_tag_values`. Options?**

Update Project Tags in the Claude Admin API returns this HTTP 400 when a tag key that accepts any value has reached its limit of different values that aren't on its list. You have three ways forward:

1. Send a value that the tag key has had before.
2. Put the information under another tag key.
3. Ask an owner to switch the key to a list in claude.ai's settings, and get the value added to that list.

The endpoint is `POST /v1/organizations/apps/projects/{claude_project_id}/tags`, in beta for eligible Claude Enterprise organizations.